Android-MCP, the open-source MCP server that connects AI agents to Android devices, has three minimum requirements in its Claude marketplace listing. It needs Python 3.13 or higher, Android Debug Bridge (ADB) and the UV package manager. The listing adds a condition for ADB: the tool has to be installed, and the Android device has to be connected and authorized.